**`Claude Code process exited with code N`**

This wrapper error, printed by a program that launched Claude Code such as the VS Code extension or an Agent SDK application, means the underlying `claude` process ended with a non-zero exit code. An example:

```text
Error: Claude Code process exited with code 1
```

The number by itself doesn't identify the failure. The actual error is in the process's own output, which the wrapper appends when it captured any and otherwise keeps in its logs.